**Q: We run Claude Opus 4.6 on an older Amazon Bedrock deployment and share tool definitions with newer ones. Safe to put `eager_input_streaming` in the shared file?**

Make it removable per deployment. `eager_input_streaming: true` is a tool field that streams input fragments as they're generated, instead of waiting for the API to buffer each parameter. Amazon Bedrock supports it for all models, but older Bedrock deployments of Opus 4.5 / 4.6, Sonnet 4.0 / 4.5 and Haiku 4.5 have returned a 400 on it.

Your Opus 4.6 deployment is in that group, so test it. If it answers with a 400, strip the field from requests to that deployment and keep it elsewhere. Where the field stays on, validate the parsed input against the tool's schema before running the tool.